**`CLAUDE_CODE_PACKAGE_MANAGER_AUTO_UPDATE`**

`CLAUDE_CODE_PACKAGE_MANAGER_AUTO_UPDATE` applies to Claude Code installations made through Homebrew or WinGet. When it is set on one of those installations, Claude Code runs the upgrade command in the background and then prompts the user to restart. The variable was added in Claude Code 2.1.129, released on May 6, 2026.